A backend developer at a bicycle shop wants her own version of the code that carries out the assistant's tool calls. She is working with the shopping agent in Anthropic's repository anthropics/commerce-agents and needs to know where that code is and how a custom version gets used.

The class is `ShoppingToolExecutor`, defined in `executor.py` of the `shopping_agent` package under `shopping-agent/core`. It has one handler per tool over the shared frame, so she can look for the handler that matches the tool she cares about. The tool contracts themselves are in `tools/registry.py`.

The route for a custom version is subclassing. She writes a subclass of `ShoppingToolExecutor` and passes it on as `executor_class`.